Overloaded analysts, messy data and strict oversight are the shared challenges of the regulated-industry customers served by Athena Intelligence, a startup that builds on Claude. As Anthropic's case study on Athena tells it, repetitive, low-value tasks consume most analyst time. Data is scattered over dozens of systems, takes enormous manual effort to synthesize, and suffers from conflicting sources, legacy formats and poor documentation. Every step must also meet these industries' demands for auditability, transparency and accuracy.